Without the Admin role in the Claude Console organization, a developer cannot change the algorithm Anthropic uses to sign an app's ID tokens for Sign in with Claude, a beta feature. An Admin starts at https://platform.claude.com/customers/oauth-apps, the OAuth apps page, and opens the app. The **Settings** tab contains the control; selecting **RS256** and confirming with **Save changes** updates the setting named **ID token signing algorithm**.